**Skills and plugin hooks in Chat (Claude Desktop on 3P)**

Skills are available in Chat in Claude Desktop on third-party (3P) with version 1.44121.4 or later, including as slash commands. They can be user-created or come from organization plugins, plugin marketplaces and user-added plugins. A skill that runs scripts needs advanced file analysis, the option that lets Claude run code in a local sandbox. Hooks from those plugins run in chats as they do in tasks, with version 1.52386.0 or later. Plugin sub-agents do not run in Chat.